Sven's company routes a model called `corp-sonnet` through its Claude apps gateway to an Amazon Bedrock application inference profile. Claude Desktop users see no 1M context option for it, because the entry names no Claude model.

He can offer the option by hand, which also works when the gateway server runs Claude Code older than v2.1.284. He lists the model twice in `models`, once with its plain ID and once with `[1m]` appended, both with the same `upstream_model` map:

```yaml
models:
  - id: corp-sonnet
    upstream_model:
      bedrock: arn:aws:bedrock:us-east-2:123456789012:application-inference-profile/sonnet-5-prod
  - id: corp-sonnet[1m]
    upstream_model:
      bedrock: arn:aws:bedrock:us-east-2:123456789012:application-inference-profile/sonnet-5-prod
```

Claude Desktop then shows the pair as one model with a 1M option. The gateway serves a `[1m]` entry without checking it, so Sven must first confirm that his upstreams serve this model at 1M.